**Q: Which metrics for a Claude support chatbot have zero tolerance for error?**

Two of the suggested task metrics target 100 percent.

Response accuracy is the first. It assesses whether the general company and product information given to the user is correct, judged against the information supplied to Claude in context. If the prompt lists business hours as Monday to Friday, 9 AM to 5 PM EST, the reply must match.

Content generation effectiveness is the second. It measures how well Claude determines when to generate informational content and how relevant that content is. In a car insurance chatbot, that means how well Claude identifies when to generate a quote and how accurate the quote is. The target is 100 percent because this information is vital for a successful customer interaction.